Before training a model for crop-disease detection, Kwame, an agronomy data scientist, wants to check his storage and see what hardware and starting images Google's cloud offers him. He would like Claude to have tools for those lookups.

The Google Compute Engine plugin on the Claude marketplace is an MCP server, a server that supplies Claude with tools, and its list includes both kinds. The disk tools are:

```
get_disk_basic_info
get_disk_performance_config
list_disks
```

The tools that list available resources are:

```
list_accelerator_types
list_machine_types
list_images
```

For Kwame's storage questions, the names point to listing disks and reading a disk's basic information or performance configuration. For his hardware questions, they point to listing accelerator types, machine types and images.